Start with the partial text, fall back to a fresh start, and give up the credit only at the end. In practice, after a Claude refusal, the first retry on another model continues the partial response with the credit token. If a 400 error rejects it, the original request goes out with the token, and after another 400 it goes out with none. That third retry must be left out if server tools have already run, or they would run a second time. This ordering is how applications recover from a rejected retry under fallback credit (beta, `fallback-credit-2026-07-01`).